**Where the sandbox's excluded commands setting is ignored**

Entries in Claude Code's `sandbox.excludedCommands` setting are not honored in every way of running the product. The release of November 16, 2026, version 2.1.326, introduced a case in which the setting is disregarded. If the list seems to have no effect, check how Claude Code was launched: the command that was changed to ignore it is `claude mcp serve`.